Email drafts, or software licensed to just one person, are Anthropic's examples of work that should never live in a shared channel. Such tasks belong where Claude runs as the individual: on that person's own claude.ai account, using their connectors and credentials, with their name on the output. In Claude Tag that place is the direct message, as opposed to shared channels, where Claude operates under an agent identity tied to the workspace.